# Sending Audio: `IZoomVideoSDKAudioSender::send()`

In the Zoom Video SDK for Windows, a virtual microphone delivers its audio through an `IZoomVideoSDKAudioSender`. The "Send Raw Audio" example from the Zoom plugin in anthropics/knowledge-work-plugins documents the method as follows:

```cpp
ZoomVideoSDKErrors send(
    char* data,        // PCM audio buffer
    unsigned int length,    // Buffer size in bytes
    int sampleRate         // Must be 32000
);
```

The first argument points to a buffer of PCM, that is, uncompressed audio samples. The second gives that buffer's size, counted in bytes and not in samples. The third has only one valid value, 32000. The result is a `ZoomVideoSDKErrors` code.

Each call should carry 20 milliseconds of sound. For mono audio at 32000 Hz, that duration holds 640 samples, which occupy 1280 bytes, so 1280 is the `length` of a full chunk.

Size and rhythm belong together, since a 20 ms chunk is meant to go out every 20 ms. The example explains choppy audio as the result of inconsistent send timing and prescribes precise intervals. A `chunkInterval` of `std::chrono::milliseconds(20)` defines the target, the time already used is measured against a `startTime` taken at the start of the iteration, and the thread sleeps for the difference:

```cpp
auto chunkInterval = std::chrono::milliseconds(20);
// ... send chunk ...
auto elapsed = std::chrono::steady_clock::now() - startTime;
std::this_thread::sleep_for(chunkInterval - elapsed);
```

Subtracting `elapsed` means that the time spent producing and sending a chunk counts toward the 20 ms period.